**The two `terraform` commands for a customer's Cloud Storage bucket**

The two `terraform` commands from the Claude Console carry your customer's user profile ID. Give them to the customer together with the Terraform file and the Cloud Storage setup steps when they hold their own Google Cloud Storage bucket for Enterprise Frontier Safeguards (EFS). Tell the customer to do only the Google Cloud steps, using the file and commands that you provided. Everything else in the setup steps is your job, and failures come to you.